**The prospect gap behind a campaign tier**

Most mid-size organizations have four or five qualified prospects at the $100K giving level, yet a campaign that must close three $100K gifts needs nine to twelve of them. That shortfall is the actual feasibility question in a fundraising campaign, and it tends to stay out of sight when the donation tiers are filled in on a spreadsheet. In the Claude app, the inline gift pyramid brings it forward by displaying the prospect requirement behind each tier.